The cold-start interview of the `product-legal` plugin (Anthropic's anthropics/claude-for-legal repository) is built on a stated premise: "Product counsel is company-specific in a way other legal practices aren't." The skill gives two illustrations. What counts as a launch blocker at a fintech is an FYI at an ad-tech company. The same feature is high-risk for a company under a consent decree and routine for a company the FTC has never heard of.